A game developer on Windows has never installed PowerShell 7, and his project still includes a few POSIX shell scripts from a collaborator. He wonders which shell Claude Code will use and whether those scripts can still run.

On Windows, Claude Code looks for `pwsh.exe`, the executable for PowerShell 7 and later, and falls back to `powershell.exe` for PowerShell 5.1. His machine therefore gets 5.1, and the detection is automatic. When the PowerShell tool, which runs PowerShell commands natively, is enabled, Claude treats PowerShell as the primary shell. His collaborator's scripts are still covered as long as Git Bash is installed, because the Bash tool then remains available for POSIX scripts.